**Wrong spreadsheet, ten thousand product blurbs**

A furniture retailer's merchandiser uploads last season's catalog by mistake, and the agent starts rewriting every listing. The developer needs a way to kill the job for good.

In Claude Managed Agents (beta), that job is a workflow run, a program written by the agent and executed by the server in the background. The client stops it by asking the agent in a `user.message`:

```python
# Python SDK
client.beta.sessions.events.send(
    session_id,
    events=[{
        "type": "user.message",
        "content": [{"type": "text", "text": "Wrong catalog. Stop all of your runs."}],
    }],
)
```

A stopped run ends with `result` `{"type": "stopped"}`, which the app reads from `workflow_run.status_ended`. The budget can block this request: while the session is `idle` with `budget_reached`, a `user.message` returns 400 until the budget is raised or removed. That change also resumes the runs the budget paused, unless an interrupt paused them too.